Claude Pro, the paid Claude chat plan for individuals, has two usage limits. The first is a five-hour limit. The second is a weekly usage limit, which applies across all models. Pro offers more usage per session than the Free plan, but it isn't unlimited, and Anthropic may apply additional limits at its discretion.